"Undisclosed" has one permitted use in the M&A Activity part of S&P Global's IB/M&A tear sheet: a transaction for which the tools genuinely return no value. The tear-sheet skill in the GitHub repository anthropics/financial-services makes this a hard rule. Whenever the M&A tools return a transaction value, that value must appear in the output. Downgrading a known deal value to "Undisclosed" is, in the skill's words, "a data integrity violation."